**Q: Older models seemed to overlook things buried deep in a long prompt. Has that gotten any better?**

The problem you are describing is known as "lost-in-the-middle," a historical issue in which models struggled to attend equally to all parts of a long context. According to Anthropic's guide "Best practices for prompt engineering for 2026," dated November 10, 2025, modern AI models, including Claude 4.x, have significantly improved context awareness capabilities, and these help address the issue.

The guide's wording is that the improvements "help address" the problem. It still recommends structuring long inputs clearly, with the most critical details at the beginning or the end.